Whenever Aiko, a game developer, wants her running Claude Code server to change modes, she stops it with Ctrl+C and relaunches it with another flag. Her phone sessions stop responding each time.

Claude Code Remote Control has a key for this. While a `claude remote-control` server runs in the `same-dir` or `worktree` spawn mode, pressing `w` in the server's terminal switches it to the other one. Switching requires a git repository or a `WorktreeCreate` hook, so a folder with neither can't switch.

Claude Code keeps the mode she switches to as the saved mode for that project, even if she started the run with `--spawn same-dir` or `--spawn worktree`. For a change that applies to one run only, she passes `--spawn <mode>` instead. Remote Control works on Pro, Max, Ultra, Team, and Enterprise plans, not with API keys.